**Reading an agent trace: what `low` effort looks like on Claude Opus 4.7**

An engineer runs a repository cleanup agent on Claude Opus 4.7 through the Messages API, with `output_config={"effort": "low"}`. Effort is the parameter that sets how many tokens Claude spends on a response. The trace looks sparse. The model opens with a tool call and no introduction, handles several file edits in one call, and finishes with a one-line confirmation.

None of this is a malfunction. When tools are involved, effort governs the calls themselves along with the prose around them. Lower levels tend to merge operations, make fewer calls overall, skip the preamble and sign off briefly. A run at a higher level might show the reverse: a plan stated before any action, more calls, a detailed account of what changed and fuller code comments.

The trace also shows that the agent removed the unused imports it was told to remove and left a neighboring dead function alone. Claude Opus 4.7 holds to its effort level more strictly than Claude Opus 4.6 did, particularly at `low` and `medium`, and at lower levels it limits itself to the stated request. `low` suits short, scoped jobs. When a job has several sections, supply an explicit checklist that names each one.

One entry does deserve action. Asked to untangle a complex dependency cycle, the model reasoned only at the surface. The remedy on Claude Opus 4.7 is a higher effort level, not a cleverer prompt. If a latency target rules that out, keep the low setting and add targeted guidance such as "This task involves multistep reasoning. Think carefully before responding."